`--threshold` sets the score a case must meet to pass in Claude Code's `claude plugin eval`, and its default is `1.0`. The score is built in two steps. A run's score is the fraction of its graders (pass/fail checks) that passed, weighted if you set weights. The case's score is then the mean across its runs. Each case runs three times by default, since a single run of a non-deterministic agent tells you little.